**Zoom Phone integration broken. What should I establish before debugging?**

The phone reference in the partner-built Zoom plugin for Claude (anthropics/knowledge-work-plugins) lists routing questions to ask first, and two of them pin down how the app connects. One is the integration surface: Smart Embed, the Phone REST API, webhooks, or URI launch through `zoomphonecall://` or `zoomphonesms://`. Another is the app's auth type, meaning Server-to-Server OAuth or user OAuth, together with who the token is acting as. The same list goes on to cover the account's posture, the exact failure, and which correlation IDs are available.